**Keeping a CLI sign-in visible to your code on Windows**

A Windows developer who signs in to Claude Platform with the CLI from within Windows Subsystem for Linux (WSL) should launch application code from WSL too, which lets that code locate the sign-in. Getting the tool into WSL takes the same script used on macOS and Linux:

```bash
curl -fsSL https://platform.claude.com/install/ant.sh | sh
```

The tool this installs is the `ant` CLI.